Managed Agents resources in the Anthropic Terraform provider (`anthropics/anthropic`, beta), such as `anthropic_beta_agent` and `anthropic_beta_environment`, need a Claude API credential that acts in one workspace. Four kinds qualify:

- a plain `ant auth login`
- a Workload Identity Federation profile with the `workspace:developer` scope
- an API key scoped to a workspace
- an unscoped API key with `workspace_id` set in the provider block, from provider 0.2.0 (not an Admin API key)